An old report at a logistics firm refers to a project label by its ID, and Tomasz, the analyst updating the report, suspects the label was retired months ago. He wants to look it up anyway and wonders whether a retired label can still be fetched.

It can. In the Claude API's beta organization endpoints, such a label is a project tag key, and a retired one is called archived. The Get Project Tag Key endpoint retrieves a single tag key whether it is archived or not:

```
GET /v1/organizations/apps/project_tag_keys/{project_tag_key_id}
```

Tomasz substitutes the ID from his report for `{project_tag_key_id}`. Because archiving does not stop the key from being retrieved here, he uses the same request for a key in current use and for one that has been archived.